`stream.renderVideo()` is the second half of video rendering in Zoom Video SDK 1.8+, according to the SDK Upgrade Guide in the partner-built Zoom plugin (Anthropic's knowledge-work-plugins repository). An app first awaits `stream.startVideo()`, then awaits `renderVideo()` with a canvas element, a user ID, and width, height, x, y and quality values.

```javascript
await stream.startVideo();
await stream.renderVideo(
  document.querySelector('#video-canvas'),
  myUserId,
  1280, 720, 0, 0, 3  // width, height, x, y, quality
);
```